**We save streamed Claude replies to our database from PHP once the loop exits cleanly. What should we verify before marking a row complete?**

Verify that a `message_stop` event arrived. In the Claude API PHP SDK, a clean exit proves nothing about completeness, because the stream ends with no error when the server closes the connection in mid-stream. Set a flag when you see `message_stop`, and treat a stream that ends without it as partial.

A second failure needs its own catch block. With Guzzle 7 as the HTTP client, a connection reset in mid-stream raises PHP's `\RuntimeException`. The SDK's broad `APIException` class covers error responses, stream error events, client timeouts and connection failures before a response, but it doesn't catch a dropped stream. Catch `\RuntimeException` as well, and leave that row unmarked too.